A `frame-src` Content Security Policy error for a site embedded in an MCP App in Claude calls for three checks. First, the origin entry declared in `frameDomains` has to be in an accepted form. Second, the `_meta` object has to be on the content item. Third, Claude has to allow origins for that kind of connector. Claude blocks origins for Community listings in the Connectors Directory and for local servers. A Verified listing must allow the origin. For a custom connector, the user must allow it in a conversation, which is available to a limited set of organizations and not in every conversation.